A museum's education coordinator was drafting a long program report with Claude Opus 5.5, and the model had stalled on reconciling attendance figures from several years. A coworker told her to ask for more effort, but she couldn't find where to do that. In Claude, the control sits beside the message box: click the model name next to the send button and choose Effort. Effort sets how long the model thinks on a request. Medium is the default for Opus 5.5, and Anthropic's advice is to move up to High when Medium stalls, since higher settings think longer and cost more without always producing better work. Her stalled report is the kind of case where a step up to High makes sense.